**Which types for strict tool use? (Claude API, Java)**

*Short version please: what do I import, and which client?*

Two types cover it in the Anthropic Java SDK: `Tool` and its nested `Tool.InputSchema`, which holds the schema of the tool's input. Since the second is nested in the first, one import brings both within reach:

```java
import com.anthropic.models.messages.Tool;
```

Strict tool use is non-beta. Send the request with `client.messages()` and build it with the `MessageCreateParams` from `com.anthropic.models.messages`. The `BetaTool*` classes in `com.anthropic.models.beta.messages` belong to the other path, `client.beta().messages()`, which this feature doesn't require.